Email alerts from risk detection depend on one piece of server setup. In self-hosted Claude Managed Agents, risk detection reviews the recent sessions of the agents you choose and reports risks in the console. To receive its alerts by email, set up email on the server first.